**Worked example in Python: stopping a batch without leaving calls unanswered**

Claude can send several member calls of the browser use tool (`browser_toolset_20260801`) in a single turn. This loop is for an application that handles those calls itself against the Claude API, with a model such as `claude-opus-5-6`. `calls` holds pairs of a tool use ID and the application's own function for running that call, which returns content blocks or raises an exception with a descriptive message.

```python
def answer_batch(calls):
    results, failed = [], False
    for tool_use_id, run in calls:
        result = {
            "type": "tool_result",
            "tool_use_id": tool_use_id,
            "toolset_name": "browser",
        }
        if failed:
            result["is_error"] = True
            result["content"] = "Not executed: an earlier action in this turn failed."
        else:
            try:
                result["content"] = run()
            except Exception as exc:
                failed = True
                result["is_error"] = True
                result["content"] = f"Error: {exc}"
        results.append(result)
    return results
```

There is no `break`. Given `left_click` on `ref_3`, then `type`, then `key`, a stale-reference failure on the click still produces three results, the last two marked as not executed. An unanswered member `tool_use` from an earlier turn makes the API return `invalid_request_error`.

Both failure branches yield the same shape: `is_error: true`, explanatory text, the echoed `toolset_name`, and no `browser_state` block (the tab report that successful results may carry).

`toolset_name` is set once at the top because every member result needs exactly the value `"browser"`, whether it succeeded or not. For that reason, pass only browser member calls to this function. A result for any other tool is rejected if it carries the field.